**`AWS_ACCESS_KEY_ID`, `AWS_SECRET_ACCESS_KEY` and `AWS_SESSION_TOKEN` in Claude Code on Amazon Bedrock**

These three environment variables hand an AWS access key to Claude Code for use with Amazon Bedrock, and they apply to the current shell only. The first two carry the key itself. `AWS_SESSION_TOKEN` is needed only when the credentials are temporary, so omit that line when the key belongs to an IAM user. AWS warns against IAM user access keys for purpose-built software or real data. In Bash or Zsh:

```bash
export AWS_ACCESS_KEY_ID=your-access-key-id
export AWS_SECRET_ACCESS_KEY=your-secret-access-key
export AWS_SESSION_TOKEN=your-session-token
```